A user cleaning a spreadsheet with Claude gets a checkpoint after every category of fix: a sample of the changes, followed by a request for confirmation before work continues. Whitespace is handled first and deduplication last, with casing, number conversion and dates between them in that sequence. Claude also reports what changed as a before/after summary. This staged procedure is defined in clean-data-xls, a skill in the financial-analysis plugin of anthropics/financial-services.